`RIVET_CLIENT_ID`, `RIVET_CLIENT_SECRET` and `RIVET_WEBHOOK_SECRET_TOKEN` are the environment variables that hold credentials in the Zoom Rivet multi-client example from the Zoom plugin in Anthropic's knowledge-work-plugins repository. They fill the `clientId`, `clientSecret` and `webhooksSecretToken` options, in that order. Both `ChatbotClient` and `TeamChatClient` read the same three variables, so the two clients share one set of credentials. The chatbot's constructor shows the mapping:

```javascript
const chatbotClient = new ChatbotClient({
  clientId: process.env.RIVET_CLIENT_ID,
  clientSecret: process.env.RIVET_CLIENT_SECRET,
  webhooksSecretToken: process.env.RIVET_WEBHOOK_SECRET_TOKEN,
  port: CHATBOT_PORT,
});
```